The Vaadin plugin in the Claude marketplace, made for building Vaadin applications, performs one check without being asked. Its listing states that it "Checks theme usage automatically after styling edits." The trigger is an edit to styling, and the thing examined is how the theme is used. The plugin also includes a skill for Aura theming.